**`system/model_fallback` in the Claude Agent SDK for TypeScript**

`system/model_fallback` is the message that reports a model fallback to consumers of the Claude Agent SDK for TypeScript. Version 0.3.174 began sending it for all fallback triggers: `overloaded`, `server_error` and `last_resort`, in addition to `model_not_found` and `permission_denied`. In the same release, the message's `trigger` field gained two new values, `server_error` and `last_resort`.